**Q: New here. I thought Claude Code was only an interactive chat in the terminal. Can I call it from a CI job or a git hook?**

You can. The `-p` flag runs Claude Code once on the prompt you give it and then exits:

```bash
claude -p "prompt"
```

That run-once form is how Claude Code ends up in CI jobs, git hooks, and shell loops. In a script you'll almost always want a few more flags alongside it. For example, `--allowedTools` pre-approves the tools the run may use, `--max-turns` caps how many turns it takes, and `--output-format json` gives you a single result object to parse.